A support engineer reading the logs of a Windows meeting recorder sees only bare numbers where attendees should be, and he wants each line to show who the person was.

The Zoom plugin's raw video capture guide for the Windows Meeting SDK, found in Anthropic's knowledge-work-plugins repository, turns a user ID into a name in two calls. Passing the ID to `GetUserByUserID()` on the participants controller (an `IMeetingParticipantsController*`) returns an `IUserInfo*`, and `GetUserName()` on that object returns a `const wchar_t*`. The name is a wide-character string, so the example prints it through `std::wcout` with an `L` string literal. It checks the pointer before using it.

```cpp
IUserInfo* userInfo = participantsCtrl->GetUserByUserID(userId);
if (userInfo) {
    const wchar_t* userName = userInfo->GetUserName();
    std::wcout << L"[VIDEO] User name: " << userName << std::endl;
}
```